**My booking tool breaks if its input has the wrong shape. Is there something on Claude Platform that enforces the shape, or do I just word the description harder?**

Use strict tool use. It is the Claude Platform feature that enforces JSON Schema compliance on Claude's tool inputs, meaning the arguments Claude supplies when it calls your tool. For a booking tool, you describe the expected input in a JSON Schema, and strict tool use holds Claude's inputs to that schema.

Writing an effective description is still part of defining a tool, alongside specifying the schema and controlling when Claude calls it. When the requirement is that inputs comply with the schema, strict tool use is the feature that enforces it.